**Q: I keep hearing "LLM" and nodding along. What is one, and is Claude just a raw LLM?**

LLM stands for large language model: an AI language model with many parameters that has been trained on vast amounts of text data. Such models can do a variety of useful tasks, including generating human-like text, answering questions, and summarizing information.

Claude, an AI assistant for life and work built by Anthropic, is based on an LLM, but it is not a raw one. The underlying model has been fine-tuned, meaning trained further on additional data, and also trained using RLHF (reinforcement learning from human feedback), a technique that steers a pretrained model toward behavior consistent with human preferences.